A real estate assistant offers Claude a custom `run_valuation` tool that reports progress and finishes later. After the valuation ends, the developer drops the tool from subsequent requests to keep them tidy. The next Messages API call returns a 400 error containing `only when the call's tool is a custom tool that the request defines`.

The valuation was an async tool call, so `messages` still hold its running result, the `tool_result` with `status: "running"`. A call with a running result needs its tool defined as a custom tool for as long as that result is in `messages`, even after the call has ended.

Deleting only the late result, the one that followed the running result, doesn't help, because the running result needs the definition too. The developer puts the `run_valuation` definition back and keeps it in every later request.